**More staff than Claude seats**

When headcount exceeds purchased seats on a Claude Team or Enterprise plan, not everyone can be invited at once, yet the AI use policy should still cover the whole organization from the first day. The admin looks at the staff check-in answers gathered during policy drafting, starts with the teams that reported the heaviest AI use, and lets the remaining staff know when their invitations are due. Claude Academy's nonprofit tutorial calls this inviting in waves.